Losing a workspace's Claude Tag data is still possible when manual disconnection in claude.ai is blocked. The route is Slack itself: someone uninstalls Claude's Slack app, and that action can both disconnect the workspace and delete its data. The uninstall is among the changes that Claude Tag read-only mode allows, so organizations using the Claude Tag API (a beta for Claude Enterprise organizations only) can't count on the mode to prevent it.